The MXC backend of the Anthropic Sandbox Runtime (srt) refuses three settings with `backend_unsupported`, because MXC cannot express them with the meaning they have elsewhere. The first is `network.tlsTerminate`, so credential masking of request headers is unavailable. The second is `network.allowLocalBinding: true`, at the session level or per command, as nothing outside the container can connect in. The third is `filesystem.disabled` at the session level: MXC is allow-list in both directions, and the nearest request would restrict rather than lift restrictions. Per command, `filesystem.disabled` keeps the session's policy, as on the srt-win backend.